Amateur astronomers send a stargazing app their sketches, telescope photos, and years of observing logs. The developer wants written feedback and must decide whether Claude Opus 4.6 can also draw star charts or discuss recent discoveries.

Claude Opus 4.6 accepts text and images and returns text. Photos and logs are valid input, and the 1M-token context window leaves room for long logs, but the reply is text, not a picture.

Two dates bound what it knows. The reliable knowledge cutoff, the date through which Claude Opus 4.6's knowledge is most extensive and reliable, is May 2025. The training data cutoff is later, August 2025. A comet reported in June 2025 falls between those dates, outside the most reliable range, so the developer can supply such details in the prompt.